In the late 2010s, a custom emoji set spread through tech-company workspaces, according to the README for a character pack in Anthropic's claude-desktop-buddy repository. Its frog offered a reaction face for every situation, the README says. That set was called the "bufo pack", and its frog, Bufo, is the character the repository uses as an example for its ESP32 desk pet.